**Isn't `stop_reason: "end_turn"` the signal that the task is complete? Every tool loop I've built on the Claude API breaks out there.**

With async tools, it only tells you that Claude's turn is over. An async call is a custom tool call that your application first answered with a `tool_result` carrying `"status": "running"`, and its real output comes later as a late result. Claude can return `end_turn` with no tool call while such a call is still running. If your loop exits on that response, the call's result is never sent and Claude never sees it.

Change the exit condition to need two things: Claude ended its turn, and no async call is running. While any call is still running, keep the loop alive, wait for a result, and send it to Claude.